An upload of Plugin files can end half finished, with the version saved but not usable yet. In that case nothing was lost, and the pending version is completed when another version create is made on that Plugin afterward. The Claude Plugins API, used by Claude Enterprise organizations, signals this state on its Create Plugin Version endpoint with status 503 and the `error_code` `registration_pending`.